The Claude Cowork product guide, published by Anthropic, names its intended readers as analysts, PMs, operators, researchers, marketers and recruiters. It extends the audience beyond those six roles to "anyone else whose day is spent moving information between systems." Its subject, Claude Cowork, is a version of Claude that reads and writes files on a user's computer, uses connected work apps and runs multi-step tasks on the user's behalf.